# Five questions teams ask before letting Claude drive a browser

These answers apply to the browser toolset class, a beta feature of the Python and TypeScript SDKs. You supply a driver, the code that operates the browser, and a supported model such as `claude-opus-5-6` decides what to do with it.

**What is the risk in reading a webpage?**
The model picks its next action from the content it has just read. A hostile page, or text that someone injected into an honest one, can therefore try to reach internal services, to pull files off the host, or to set off actions with real effects.

**Does Anthropic's API screen the addresses for me?**
No. The API doesn't filter the URLs Claude opens, and the SDK checks none of them until you give it a URL policy.

**What exactly is a URL policy?**
It is a function you write and pass as `url_policy` (Python) or `urlPolicy` (TypeScript). The SDK invokes it ahead of your driver's `navigate`, with two arguments: the call's context, typed `BetaURLContext`, and the URL as Claude wrote it. Making it production ready is your responsibility.

**Once I have a policy, is all traffic covered?**
Only the URL inside each `navigate` call is examined, so the policy isn't a network control. The SDK skips it when the `navigate` value is `"back"`, `"forward"`, or `"reload"`. Clicked links, submitted forms, redirects, and requests that a page starts by itself never reach it. Your driver alone sees those.

**My container has egress rules. Can I ignore `file:` and `javascript:` URLs?**
Egress rules, the container's restrictions on outbound network traffic, stop neither. A `file:` URL gives Claude read access to files on the browser host. A `javascript:` URL executes script in the current page, and turning `javascript_exec` off doesn't prevent that.